Agents' sessions that end permanently are the risk when self-hosted Claude Managed Agents 0.20.0 runs behind a PgBouncer older than 1.26 in transaction mode. The release being replaced has the opposite problem: version 1.26 or later can make it stall. For that reason, any deployment whose servers use transaction mode, Azure's built-in PgBouncer included, should leave the mode first and upgrade afterward. Some requests can fail while the change is under way, so schedule it for a low-traffic period. The version requirement for transaction mode on 0.20.0 is PgBouncer 1.26 or later.